A laundromat's machine-status page needed a "minutes remaining" label. Claude Opus 4.5 delivered the label along with a formatter class, a settings file and support for several time units.

Claude Opus 4.5 and Claude Opus 4.6 tend to overengineer in this way, creating extra files, adding unnecessary abstractions, or building in flexibility that nobody requested. If you see it, add specific guidance to the prompt that keeps solutions minimal. Anthropic's sample prompt begins:

```text
Avoid over-engineering. Only make changes that are directly requested or clearly
necessary. Keep solutions simple and focused:
```

It continues with rules on scope, documentation, defensive coding and abstractions, and ends with a yardstick for the whole job:

```text
The right amount of complexity is the minimum needed for the current task.
```

For the laundromat, the minimum is the label plus anything clearly necessary to display it.